**Q: I keep seeing a title about Notion and Claude Code on claude.com. Is it an article, a course, or something else?**

It is a webinar. "Building with Claude Code: Inside Notion's AI development workflow" is listed on claude.com as on demand, and it showcases Notion's partnership with Anthropic on AI-assisted development. The page describes that partnership as "shaping the future of AI-assisted development."

Four speakers are featured. Wyatt Horan represents Applied AI at Anthropic. The other three come from Notion: Ben Kraft (Software Engineer, AI Dev Experience), MJ Felix (Product Manager) and Sharabesh Ramesh (Software Engineer). Their subject is Claude Code, including how Notion helped shape it early on and how Notion's engineers work with it.